A backend developer who usually writes Go has inherited a Rust service that talks to Claude, and she keeps searching the client object for one flat list of functions. The Anthropic Rust SDK (`anthropic-sdk-rust`) isn't laid out that way. It groups API methods under resource accessors, which are methods on the client named after an area of the API: `client.messages()`, `client.models()`, `client.files()`, `client.skills()`, `client.user_profiles()` and `client.organization()`, among others.

She picks the accessor for the area she needs, calls a method on it with that method's params struct, and awaits the call to get the method's response type. Creating a message, for instance, takes a `MessageCreateParams` and yields a `Message`:

```rust
// params is a MessageCreateParams
client.messages().create(params).await
```

Listing models follows the same pattern, with `ModelListParams` going in and `Page<ModelInfo>` coming back.